**Dragged a batch into a Cowork project and nothing was added**

*I dragged about ten items into my Cowork project, one of them from a network share, and none showed up. Shouldn't the others have gone through?*

The share is the reason. If one of the dragged items is a `\\server\share` path, Cowork adds none of them. Leave that item out and drag the rest again.

For other items that can't be added, the app reports them in a short form: it names up to three and gives a count for the rest. So if five files or folders fail, you see up to three names plus a number for the remainder, not a full list.